A real-estate listing service built a small viewer that shows a flagged prompt on the left and Claude's reply on the right. On one record the viewer crashes while trying to draw the right-hand side.

The likely cause is an empty reply. In the Safety Cases API (beta, part of the Compliance API), reading a message that Anthropic flagged returns the exchange in `details.content`. That object holds the stored `request` and `response`, and `response` is `null` when no response was stored. A complete one looks like this:

```json
{
  "type": "create_message",
  "request": {
    "model": "claude-opus-5-6",
    "max_tokens": 1024,
    "messages": [{ "role": "user", "content": "Hello, Claude" }]
  },
  "response": {
    "id": "msg_01XFDUDYJgAACzvnptvVoYEL",
    "type": "message",
    "role": "assistant",
    "content": [{ "type": "text", "text": "Hello! How can I help you today?" }]
  }
}
```

The viewer should test `response` for `null` and show the request alone in that case.